**Q: I'm building a little inbox that shows someone their Zoom Phone text messages and faxes. What can I read with the basic user permission?**

The basic permission is the classic OAuth scope `phone:read`, which Zoom describes as "View your phone information". In the Classic OAuth Scopes reference that ships with the Zoom plugin in Anthropic's knowledge-work-plugins repository, its SMS APIs are Get user's SMS sessions, List user's SMS sessions in descending order, Get SMS session details, Get SMS by message ID, Sync SMS by session ID and List user's opt statuses of phone numbers. For faxes, it covers Get extension's fax logs and Download fax file. Post SMS message and Send fax appear under `phone:write` instead.